**Q: What happens to past runs when someone deletes a scheduled task? Is there a trash folder or undelete call in the Compliance API?**

There is no way to get them back through the API. When a user deletes a scheduled task, the sessions that its runs started are deleted along with it. A session is one conversation with Claude, and its transcript is the sequence of prompts, responses, and tool calls and results. The Compliance API's remote session endpoints, available only to Claude Enterprise organizations, stop returning a session once it is deleted, and its transcript cannot be recovered through the Compliance API. The timing is in the user's hands, since a task can be deleted at any time. Export the transcripts you must keep on a regular schedule.